The Data plugin for Claude provides six slash commands, which are command names that begin with a forward slash:

- `/analyze`
- `/explore-data`
- `/write-query`
- `/create-viz`
- `/build-dashboard`
- `/validate`

In that order, they cover ad-hoc data questions, dataset profiling, optimized SQL, Python visualizations, interactive HTML dashboards and a quality check on an analysis before it is shared.